Will a strict allowlist stop an agent from reading the repository or memory store you gave it? In Claude Managed Agents (beta) it will not. Three kinds of attached resource, namely files, memory stores, and GitHub repositories, remain usable however short the host list gets. You can cut the environment's list down to the few hosts the agent must contact without adding entries for those attachments. The list in question is `allowed_hosts` (`allowedHosts` in Java and PHP, `AllowedHosts` in C# and Go).